**Can my MCP server ship ready-made instructions for the model?**

*I'm new to this. My team has a few carefully worded instructions we reuse all the time, and I'd love for our server to offer them instead of everyone retyping them. Is there a name for that?*

Yes, the name is Prompts. In version 2026-07-28 of the Model Context Protocol (MCP) specification, Prompts are pre-defined templates or instructions that guide interactions with a language model, and they are one of the three primitives (basic building blocks) a server provides. Your reusable wording fits this description. The other two primitives serve different needs: Resources carry structured data or content for extra context, and Tools are executable functions. Prompts are user-controlled, so a person chooses to invoke them.